**Q: I deployed the sample gateway for Claude Tag federated agent access and figured it would accept any agent in my organization out of the box. It's rejecting them. Bug?**

That's the default behavior. The sample gateway accepts only the subjects listed in its configuration, so an agent that isn't listed is refused. It also logs the verified subject of each agent it rejects, which tells you what to consider adding. Add a logged subject only if it starts with your **Subject prefix**, `wimse://identity.anthropic.com/org/<your organization ID>/agent/`. To accept every subject with that prefix instead of a list, use an `organization_principals` entry in the sample gateway's `config.yaml`.